**`SDKAssistantMessageError` values (TypeScript Agent SDK)**

`SDKAssistantMessageError` is the type of the optional `error` field on an `SDKAssistantMessage`, the TypeScript Agent SDK's assistant response message. It takes one of twelve string values: `'authentication_failed'`, `'oauth_org_not_allowed'`, `'account_on_hold'`, `'billing_error'`, `'rate_limit'`, `'overloaded'`, `'invalid_request'`, `'model_not_found'`, `'server_error'`, `'max_output_tokens'`, `'cloud_credential_error'` or `'unknown'`. `'model_not_found'` covers more than its name says: the selected model either doesn't exist or isn't available to your account or deployment.

```typescript
if (message.type === "assistant" && message.error) {
  console.log(message.error);
}
```